Imagine a C# app that asked a Claude Managed Agents session (beta) for a prime-number script and then saw its event stream go quiet and throw. The agent's turn may still be in progress. Repeating the request is a mistake. What the app needs is a new connection plus a look at the session's current status and past events to learn what it missed. The same holds when the stream simply ends early. The exception seen for a stall is `TaskCanceledException`, and the new connection comes from `client.Beta.Sessions.Events.WithRawResponse.StreamStreaming(session.ID)`.